**How do I turn token counts into dollars for a Claude API call?**

Follow the method in the Claude Cookbook's latency optimization notebook. Take four counts (input tokens, cache writes, cache reads and output tokens), multiply each by the model's rate per million tokens, add them up and divide by 1,000,000. Double the total if fast mode, a beta on Claude Opus 5.5, was used. In Python, with Opus 5.5 list prices from October 16, 2026:

```python
rates = {"input_tokens": 4.00, "cache_write": 5.00, "cache_read": 0.20, "output_tokens": 20.00}

def dollars(tokens, fast=False):
    usd = sum(tokens[kind] * rate for kind, rate in rates.items()) / 1e6
    return usd * (2.0 if fast else 1)
```

The counts can come from one call or be summed over a whole task. Other models have their own rates.